Every call fails with `404`. A developer at an insurance firm, building a sync job that manages Claude in Slack through her own HTTP client, has rechecked the URL repeatedly and begun to suspect that the endpoints aren't live.

When all requests to the Claude Tag API come back `404`, the beta header is the thing to check. This API manages Claude Tag in Slack, is in beta, and is available to Claude Enterprise organizations only. Without the header, every request returns `404`, as if the endpoint didn't exist. The fix is to send this on each request:

```
anthropic-beta: experimental-claude-tag-2026-10-21
```

It goes alongside `x-api-key` and `anthropic-version: 2026-10-21`. The SDK and the `ant` CLI send `anthropic-beta` and `anthropic-version` automatically, while a hand-built client or a cURL command has to set them explicitly.